**Turning a product listings page into a CSV file**

When a web page lists items and you want each one's name, price, and availability saved as CSV, you can have Claude visit the page, read its content, and organize those fields into the file. That capability comes from Claude Code's Chrome integration, which you turn on by launching `claude --chrome` with the Claude in Chrome extension installed. It is available on Pro, Max, Ultra, Team, and Enterprise plans, but not when you authenticate with an API key, use a third-party provider such as Amazon Bedrock, or run in WSL.